# Self-test: true or false on OAuth through an MCP tunnel

These statements concern Claude Enterprise connectors for MCP servers behind an MCP tunnel. **Tunnel OAuth configuration** is a connector setting that holds the OAuth URLs. Split metadata is the alternative, in which the published OAuth documents are edited to list tunnel hostnames for Claude.

**1. The Issuer field needs a hostname that Claude can reach.** False. Claude only validates with it, so `https://sso.example.corp:8443` works, provided it is the `https://` issuer identifier in the server's metadata and tokens.

**2. Any public `https://` URL is valid as Token endpoint.** False. A public URL must be reachable by Claude and share its origin (scheme, host and port) with **Authorization endpoint**. The only other choice is a URL under `tunnel.anthropic.com`. **Registration endpoint** follows the same rule, since these URLs receive the token exchange and the client credentials.

**3. Dynamic client registration limits Requested scopes.** True. Each space-separated scope must be one that Claude registers, taken from the MCP server's `401` response or, if it names none, from `scopes_supported` in the protected-resource document. Otherwise, use your own OAuth client. Add `offline_access` when the authorization server's metadata lists it, to keep members connected.

**4. With split metadata, a near match on `iss` is enough.** False. Claude rejects the sign-in unless an RFC 9207 `iss` value in the redirect equals the new `issuer` exactly.

**5. Publishing split metadata always requires a new connector.** False. An existing connector without **Tunnel OAuth configuration** needs only 5 minutes, and Claude rereads the metadata at the next sign-in. An Owner removes and re-adds a connector that has the setting on, this time with it off, and members reconnect. A missing connector is added with the setting off.